A frontend developer likes the idea of Claude tending her pull request while she is in meetings, but her reviewers often leave design comments that she wants to answer personally. She is happy to hand off only the mechanical failures.

In Claude Code, `/autofix-pr [prompt]` spawns a cloud session that watches the current branch's PR and pushes fixes. By default, that cloud session is told to fix every CI failure and every review comment, which is broader than she wants. Passing a prompt gives the session different instructions:

```
/autofix-pr only fix lint and type errors
```

With this prompt the session is told to handle lint and type errors instead of everything, which leaves the design discussion to her. Running `/autofix-pr` with no prompt keeps the default instructions. Either form requires the `gh` CLI and access to cloud sessions.